**Session counts in my Claude Code report look too low. I store records in a dict keyed by user. What's wrong?**

Your dict probably overwrites earlier records with later ones. In the Claude Code Analytics API, a record covers one combination of dimension values, not a whole day for one person. An actor (a user or an API key) can have several records for the same date, one per combination of `terminal_type`, `customer_type`, `subscription_type` and `is_remote`. Group by `actor` and add the records up. In Python, with `records` holding the `data` items from all pages:

```python
from collections import Counter

sessions = Counter()
for r in records:
    a = r["actor"]
    name = a["email_address"] if a["type"] == "user_actor" else a["api_key_name"]
    sessions[(a["type"], name)] += r["core_metrics"]["num_sessions"]
```